**Q: How often do monitors visit a site in a protocol drafted with the clinical-trial-protocol skill?**

The schedule in Anthropic's clinical-trial-protocol skill (GitHub repository anthropics/healthcare, protocol Section 10.7) has two fixed visits and a variable series between them. A site initiation visit happens before the first participant is enrolled, and a close-out visit happens after the last participant completes the study.

Periodic monitoring visits in between depend on the study's risk and its enrollment rate:

- High-risk studies are visited monthly or quarterly.
- Moderate-risk studies are visited quarterly or semi-annually.
- Low-risk studies are visited semi-annually or annually.

These frequencies go into a preliminary protocol that still needs professional review.